**SDK helper or raw calls: what are my options for implementing browser use?**

There are two routes on the Claude API, and your application runs the browser in both.

The first is the SDK's browser toolset class. It is in beta, the SDK's tool runner can drive it, and it is the place to begin if you write Python or TypeScript.

The second is handling the calls yourself. You declare `{"type": "browser_toolset_20260801"}` in `tools`, with no `name` and no beta header, and your own code executes each action Claude requests. That code has to run a turn's calls in order and return one `tool_result` per call, each echoing `"toolset_name": "browser"`. Neither route changes the fact that browser use isn't offered in Managed Agents.